A shift-scheduling tool for restaurants shares one request builder across several Claude models. The builder attaches a setting for how hard the model should work, and the developer expects it to make Claude Haiku 4.5 think through tricky staffing conflicts as well.

That setting is the effort parameter, which Claude Haiku 4.5 does not support. The model also lacks adaptive thinking, the mode in which a model chooses how much to think. What Claude Haiku 4.5 offers is manual extended thinking: the request sets `thinking.type: "enabled"` and supplies `budget_tokens`, the thinking budget chosen by the developer.

The request builder therefore needs a branch. When the target is `claude-haiku-4-5-20251001` or its alias `claude-haiku-4-5`, it should leave out effort, enable extended thinking, and provide a `budget_tokens` value suited to the scheduling problem.